**Timeline of a first run: checkpoints in Claude for Manufacturing onboarding**

The `onboarding` skill configures the Claude for Manufacturing plugin for one plant over twelve steps. These are the points at which its rules limit or direct what Claude does.

**Step 1, systems.** The plant names its ERP, CAD, CMMS and document systems, and the four supported connectors are tested. Claude must not pull any business data during this step.

**Step 2, document drop.** Reading is limited to what the user hands over, and classification comes before any deep read.

**Throughout the interview.** A deferred answer is never pushed for. "I'd have to ask" ends the question.

**Step 11, first turn.** The full Plant context profile is shown, in the format and with the field names set by `reference/config-profile.md`. The turn ends by offering two replies: "yes", which covers the files and both private pages so every new task finds them, or "yes, folder only".

**Step 11, after approval.** The profile is written and the config profile page, an HTML rendering of it, is produced.

**Step 11, close.** The gaps list follows, which the skill calls its most useful output. Built from the degradation map in that same reference file, it records each missing item, the skills affected and the way each one degrades.

**Step 12, connector options.** Each named system outside Microsoft 365, Oracle NetSuite, Infor M3 and Autodesk Fusion is checked against its registry row, then by a search for a vendor-published MCP restricted to the vendor's domain or docs. The registry's access tier and what `custom-connector` would need come last. Without web search, Claude says so and gives "not in our registry — check your vendor's docs".